Darnell administers the gateway in front of several internal AI tool servers. To route traffic, he wrote a plugin that opens every incoming POST, parses the JSON, and picks out the values he needs. He dislikes maintaining a parser at the network edge.

The Streamable HTTP transport of the Model Context Protocol (MCP), revision 2026-07-28, is designed with intermediaries such as his gateway in mind. In this transport each message is an HTTP POST to a single MCP endpoint, and selected fields from the message body are mirrored into HTTP headers. Intermediaries can then route and inspect requests without parsing the body.

Darnell can base his routing rules on the mirrored headers for the fields they cover. The headers are copies: the message body remains the source of truth, and the binding defines how mismatches between header and body are rejected.